**How to prepare a Claude API application for API version `2026-10-21`**

Moving an application to a newer Claude API version can change which request parameters the API accepts. Anthropic occasionally deprecates parameters that no longer apply to current models, and a deprecated parameter can stop working in two ways: a new model can reject it, or a new API version can remove it for every model. Version `2026-10-21` does the second for `temperature`, `top_p` and `top_k`.

1. **Find every place that sets the three parameters.** Search request builders, shared defaults and configuration files for `temperature`, `top_p` and `top_k`. Under `2026-10-21`, a request that carries any one of them gets a 400 error, whichever model it names.

2. **Delete them instead of adjusting them.** The parameters are removed in that version, so a different value does not help. The recommended replacement is to omit them.

3. **Move the intent into the prompt.** Ask what each setting was meant to achieve, then state that goal as an instruction. Prompting is the recommended way to guide model behavior once these parameters are gone.

4. **Clean up the services that are not upgrading yet.** An API version earlier than `2026-10-21` protects only some requests. On those versions, a non-default value for `temperature`, `top_p` or `top_k` already returns a 400 error on Claude 4.7 and later models and on Claude Mythos Preview. A service that stays on an old version but switches to one of those models meets the same error.

5. **Test before switching.** Run representative tasks with the parameters omitted and the revised prompts in place, then adopt the new version. Anthropic's migration guides give the migration steps.